Seeing a thread go idle without seeing anything its agent said is expected when you watch only one stream in Claude Managed Agents (beta). For threads created by a workflow run, the execution of a program the agent wrote, message events remain on the individual thread's stream. Thread webhooks fire the way they do for other child threads. What does cross over is `session.thread_created` plus `session.thread_status_running`, `session.thread_status_idle` and `session.thread_status_terminated`, and these land on the primary stream.